# Worked example: a Bedrock agent that asks before it uses `bash`

This example uses `anthropic_beta_bedrock_agent`, the resource in the public beta Anthropic Terraform provider (`anthropics/anthropic`) that defines a Managed Agents agent on Amazon Bedrock. The goal is an agent with a skills folder in its sandbox and a confirmation step for `bash` calls.

```terraform
resource "anthropic_beta_bedrock_agent" "example_beta_bedrock_agent" {
  execution_identity = {
    aws_role = { role_arn = "arn:aws:iam::111122223333:role/ExampleAgentRole" }
  }
  model  = { id = "us.anthropic.claude-sonnet-5-5" }
  name   = "My First Agent"
  skills = [{ sandbox_path = { path = "/workspace/skills" } }]
  tools = [{
    agent_toolset_20260401 = {
      configs = [
        { bash = { permission_policy = { always_ask = {} } } },
        { edit = { permission_policy = { always_allow = {} } } },
      ]
    }
  }]
}
```

**The skills line.** `sandbox_path.path` is an optional string holding a folder's absolute path. `/workspace/skills` satisfies its rules: at most 1024 printable ASCII characters, no ".." segment and no template variable. A path such as `/mnt/memory/skills` would break them. Sessions write to `/mnt/memory`, so that folder and everything beneath it are excluded.

**The toolset.** `agent_toolset_20260401` has two optional attributes. This configuration sets `configs`, the list of per-tool overrides, and omits `default_config`, which would carry a default configuration for all tools in the set.

**The policies.** The `bash`, `edit` and `glob` blocks can each include a `permission_policy`, which decides whether calls to the tool are auto-approved or need confirmation. Three optional blocks are on offer inside it: `always_allow`, `always_ask` and `auto`. The schema gives these blocks no nested fields for `bash` or `edit`, which is why the example writes them as `{}`.